**Why a nested object can break an MCP tool call in Claude**

A tool call can fail in a Claude chat conversation when a Model Context Protocol (MCP) server asks for input with a schema containing a nested object, or any other type or string format outside what specification version 2026-07-28 allows. Claude can refuse such a form. For a form that it shows, Claude tests the answer against choices, ranges, lengths, string formats, item counts, and `required` before sending it, but server-side validation of each answer remains necessary. These behaviors belong to form elicitation, the schema-based way of asking the person for input.